**I'm an organization owner, not the primary owner. Can I make the compliance key myself?**

*We need a key for just our one Claude Enterprise organization, and our primary owner is away.*

Yes, as long as the Compliance API is already enabled. Either the organization's primary owner or an organization owner can create a single-organization Compliance Access Key, which accesses that organization only.

1. Sign in to claude.ai.
2. Open **API** under **Organization settings** (claude.ai/admin-settings/api-access).
3. Find the **Keys** section and click **Create key**.
4. Name the key and select one or more scopes.
5. Click **Create**.

The secret starts with `sk-ant-api01-` and appears in full only once, so move it into your secrets manager immediately.